**Requesting the next page of an MCP list**

Suppose a Model Context Protocol (MCP) server answered `resources/list` with a page of results and `"nextCursor": "eyJwYWdlIjogM30="`. To continue, the client issues another list request and passes that same value back. In specification version 2026-07-28 the value goes in the `cursor` field of `params`:

```json
{"jsonrpc": "2.0", "id": "124", "method": "resources/list", "params": {"cursor": "eyJwYWdlIjogM30="}}
```

This request is shortened and is not complete as written, since the required `_meta` request metadata fields MUST be present in anything actually sent.